Kwame is building an admin screen for a marketing agency that shows a skill revision's name, its description and a creation date. He wants a mock payload so that he can lay out the screen before wiring up the live call.

The call he needs is the Claude API's Get Skill Version endpoint, `GET /v1/skills/{skill_id}/versions/{version}`, which returns a `SkillVersion` object. An example 200 response looks like this:

```json
{
  "id": "id",
  "created_at": "2024-10-30T23:58:27.427722Z",
  "description": "description",
  "name": "name",
  "skill_id": "skill_01JAbcdefghijklmnopqrstuvw",
  "type": "skill_version"
}
```

The example holds six fields: `id`, `created_at`, `description`, `name`, `skill_id` and `type`. Kwame can bind `name` and `description` to text labels, parse `created_at` as a timestamp, and expect `type` to read "skill_version".